**We left an unpinned `"auto_install"` marketplace in our config because it never installed anything. Safe to leave it when we update Claude Desktop on 3P?**

Check it first, because 19.9903.0 changed this. In earlier versions, certain unpinned `"auto_install"` or `"required"` entries acted as `"available"`. These were a Git entry with no credential or a `url` entry on your organization's own server, plus a `github` entry without `ref` for `anthropics/knowledge-work-plugins`, `anthropics/financial-services`, `anthropics/claude-for-legal`, or `anthropics/life-sciences`.

Once a device updates to 19.9903.0, such an entry begins installing its plugins. If they should remain optional, change `installationPreference` to `"available"` before devices update. If you want a single version installed, pin the entry with a full commit SHA in `ref`, or `manifestSha256` for `url`.